When a franchise bakery appoints an area lead, its back-office app is supposed to give that person the power to manage who joins the company's Claude Enterprise organization. The developer planned to set this at invitation time, or failing that, to promote the lead afterward.

Neither route is open. The Admin API assigns only two roles in a Claude Enterprise organization, `user` and `managed`, and the limit applies both to invite creation and to role updates. Administrative roles such as owner and membership admin are assigned in claude.ai organization settings.

The app can still handle the first half: invite the lead as `user` or `managed`, using an Enterprise Admin API key with the `write:members` scope. The administrative role is then granted in claude.ai. From that point, the API can neither modify nor remove that member.